A session pod that has stopped after half an hour without activity is expected behavior when Claude Managed Agents (beta) sandboxes run on Kubernetes through the `cma-sandboxes` Helm chart. Nothing in `/workspace` goes away at that point, since the volume lasts until the session itself ends, and the session's next message brings up a pod attached to it. The 30-minute figure is a default, held in the chart's `sandbox.idleTimeout` setting.